Certificates at an energy utility come from its own internal authority, including the one used by the install that lets Claude read outage reports. That install was given the wrong identifier, and the engineer needs the right destination to trust the company's certificate authority (CA).

When the ID of a Claude Enterprise MCP tunnel is corrected on an install with a self-supplied CA or server certificate, an Owner looks for the CA on the correct tunnel's page in claude.ai. Two findings call for action:

- **The CA is missing:** the Owner adds it.
- **The CA is revoked there:** it must not be added. The revoked CA is replaced instead, and the old fingerprint is used later, in the steps for revoking the unused credentials.

After that, the engineer deploys the correct value.